**I assumed every Zoom Virtual Agent integration needs a native bridge and a backend. Is that so?**

No. In the architecture given by the virtual-agent skill of the Zoom plugin for Claude, both of those layers are marked optional. The first is a native bridge for Android/iOS. The second is backend automation, which uses OAuth together with REST knowledge base (KB) APIs. They appear as the last two lines of the skill's diagram:

```text
  -> Optional native bridge (Android/iOS)
  -> Optional backend automation (OAuth + REST KB APIs)
```

The four layers listed above them carry no optional label: the web or mobile host app, the Zoom Campaign SDK (`zcc-sdk.js`), campaign or entry routing, and bot conversation state.